**Modeling a dictionary-style field for Claude's JSON output**

*Product specs vary a lot, so I left `specs` as an object with no keys defined and hoped that Claude would fill it in. It's empty. What shape should I use?*

The choice depends on whether you know the keys. When a field in Claude structured outputs comes back as an empty object, there are two fixes. If the keys are known, list them in the schema:

```json
{
  "type": "object",
  "properties": {
    "color": {"type": "string"},
    "weight": {"type": "string"}
  },
  "required": ["color", "weight"],
  "additionalProperties": false
}
```

If you can't know them ahead of time, which sounds like your case, use an array instead of an object. For example, each item could hold one spec's name and its value.